**Choosing a moderation approach for a changing in-house policy**

Picture a marketplace whose non-engineering policy team revises its own listing rules frequently, owes sellers or auditors an explanation for each decision, and re-checks the same listings across placements or whenever the policy version changes. Those circumstances favor having Claude compile the policy text into deterministic rules and extract typed fields, with an engine that never calls a model issuing verdicts. The Claude Cookbook describes this compiled-rules pattern in "Content policy enforcement with Claude" and names such conditions as its good fit.